**Q: I'm getting tired of pasting our negotiation playbook into Claude every single time I review something. Surely there's a better way?**

Put it in a project. A Claude project keeps the files and instructions you reuse in one place, and each chat you start inside the project uses them. For NDA work, you might add your playbook, your form NDA, and your fallback clauses as files, write your standing instructions once, and start every NDA review chat there. Those chats begin from your playbook without any pasting. Projects don't have to be organized by agreement type, either. You could make one for another kind of agreement, for a single matter, or for a policy area such as privacy.